Suppose a Compliance Access Key can read several claude.ai organizations, but only some of them matter for a given query. By default, the Claude Enterprise Compliance API's remote session list (`GET /v1/compliance/apps/sessions/remote`, which lists cloud sessions such as Cowork on claude.ai web or mobile) includes all of the readable organizations. Limiting it to a chosen subset takes an explicit filter with a ceiling of 500 values, and that filter is `organization_ids[]`.